A user-installed Claude Code mod may register hooks to act on the system prompt's section list (`prompt.compose`), a single section (`prompt.section`), the context accompanying a conversation's first message (`prompt.context`), a reminder or similar message Claude Code adds for Claude (`prompt.attachment`), or a settings hook event (`classic.<Event>`, for instance `classic.Stop`). In some sessions none of them fires. The cause is default behavior of `sec-default@builtin`, the built-in guard, which loads on machines with managed settings or `managed-mcp.json`, or with `/login` credentials for a Team or Enterprise plan.